Marta maintains a billing service, and when Claude Code reaches a hard design question she pastes the problem into a second window to see what another model says. She would rather Claude ask for that opinion itself.

Claude Code has a server-side advisor tool that Claude can call, and the `advisorModel` setting picks which model answers those calls. The key is unset by default, which leaves the advisor off. Marta turns it on by naming a model at least as capable as her main one:

```json
{
  "advisorModel": "opus"
}
```

Removing the key turns the advisor off again. She shouldn't build long-term habits around it, because the advisor is deprecated and turns off starting in January 2027.